Rafael, a lawyer on a procurement team, has installed an AI governance tool but has not finished setting it up. A buyer needs an answer today about a planned AI practice, and Rafael fears he is blocked.

He is only partly blocked. The policy-monitor skill, from the ai-governance-legal plugin in Anthropic's claude-for-legal repository, checks the `## Outputs` section of the plugin's CLAUDE.md config. If that section still contains `[PLACEHOLDER]`, the skill tells Claude to say that outputs aren't configured yet and to offer a direct-query check: Rafael describes the plan, and Claude diffs it against the current AI policy. The crawl sweep, which scans saved outputs for policy drift, is not enabled yet. To enable it, Rafael runs the setup interview and provides the outputs folder path:

```
/ai-governance-legal:cold-start-interview
```